`analyze_legal_question` is one of the tools of the Descrybe Connector, which belongs to the Descrybe Legal Engine plugin in the Claude marketplace. According to the plugin's listing, the connector can help analyze a research question. This capability sits alongside the connector's other legal research tools, which give Claude ways to work with U.S. primary law, such as searching cases and retrieving case summaries.